**Of the data types that EFS can write to our bucket, is there one with no conversation text in it?**

Yes: Safety Correspondence. Among the three categories that customer-owned storage (a bucket in your own cloud account) can hold under Enterprise Frontier Safeguards, which is in beta, it alone never includes prompts or responses.

Three kinds of items make it up. Safety Cases are what your team reviews, Safety Notices are the second kind, and Safety Case Responses are the ones you write. The other two categories do carry prompts and responses: Sealed Safety Data has them, plus model reasoning, encrypted in Anthropic's format, and a Transcript is a readable copy of a prompt and response.